A start of Claude's virtual machine with no matching record in the OpenTelemetry collector can't be read as a successful or a failed install of the EDR (endpoint detection and response) sensor. Delivery from Claude Desktop is a single attempt per batch, so a batch that the collector doesn't accept is dropped, and quitting the app can lose a record too. This holds for both `lam_vm_edr_extension_install_completed` and `lam_vm_edr_extension_install_failed`.